**Claude API or Claude Platform on AWS: any gap in budgeted thinking?**

*We can route traffic through either. I'm curious whether going direct to the Claude API gets us more models that accept a thinking token budget.*

It gets you one more. For extended thinking (`thinking.type: "enabled"` plus `budget_tokens`, on the Messages API), both platforms share four models: Claude Opus 4.5 and Claude Haiku 4.5 as available, Claude Opus 4.6 and Claude Sonnet 4.6 as deprecated. The Claude API adds Claude Mythos Preview, marked available, which gives it five models and the longest list of any platform.

Unless you need Claude Mythos Preview, this feature won't decide your routing. It is legacy on both: prefer adaptive thinking on any model that accepts it, and expect a 400 error from Claude 4.7 and later models.